A paralegal finds that a ready-made setup for Claude is close to how her firm reviews documents, but not quite. She wants to adjust it and pass the result to a colleague, and she worries that this will be hard. In Cowork, a plugin is made of skills, connectors, slash commands, and sub-agents, and every one of those components is file-based. Anthropic says this is why plugins are easy to build, edit, and share. Changing a plugin means changing its files. She also doesn't have to do the tailoring alone: Anthropic suggests customizing each plugin using Claude to make it right for the user and their team. She could take the open-source Legal plugin and work with Claude to fit it to her firm.